# Reference: plans and platform differences for the cloud browser in Claude

The cloud browser is a browser on Anthropic's servers that a user can take control of and then return to Claude. It appears as a card in a chat or task.

## Who has it

| Plan | Cloud browser |
|---|---|
| Pro, Max, Ultra | In beta, rolling out gradually |
| Free, Team, Enterprise | Not available |

The rollout covers web, desktop, and mobile. Because it is gradual, a subscriber on an eligible plan may not have the feature yet.

## How the controls differ by platform

| Action | Web and desktop | iPhone and Android |
|---|---|---|
| Open the browser from its card | Select the side panel icon, with the tooltip "Open browser in side panel" | Tap the card, or tap "Open" |
| Take over from Claude | "Take control" | "Take control" |
| Return control | "Hand back to Claude" | "Hand back" |

## What applies whichever device is used

Claude can see what the user enters while the user is in control. The return button is one of three ways that control goes back to Claude. The other two are a time limit, after which control returns by itself, and closing the browser's panel.

This affects anyone who signs in to a site, because Claude stays signed in to that site in that chat or task and can act as the user. A user who doesn't want that should sign out first, from the site and from any account used to sign in, such as Google or Apple.